When a problem comes back after an earlier fix, the new report has to explain why that fix did not hold, and writing the old action down again is not enough. This condition is triggered when a recurrence check turns up a prior CAPA, a corrective and preventive action, that failed. The place for that explanation is D7, the discipline of an eight-part 8D report devoted to preventing recurrence, and the instruction to Claude comes from the root-cause-capa skill of Claude for Manufacturing.